Semrush is a plugin listed in the Claude marketplace at claude.com/marketplace/plugins/semrush, where an "Add to Claude" link lets a user add it to Claude. Its listing names seven areas of coverage: SEO (search engine optimization), keyword research, competitor analysis, traffic and market analytics, backlink analysis, domain analysis and PPC (pay-per-click advertising).